**Why an Admin API key does not work for registering an OIDC issuer**

Someone holding an Admin API key cannot use it to register an OIDC issuer for workload identity federation on the Claude API, because that kind of key is refused for this operation. The credential needed is an OAuth access token scoped to `org:admin`. Running `ant auth login --scope org:admin` yields one, and a workload identity federation rule is the other way to obtain it. This requirement belongs to Create Federation Issuer, the endpoint at `POST /v1/organizations/federation_issuers`.